Claude Tag can turn a thread into a ticket. In an IT help channel, Claude files the request under its own name and assigns it to the owner, the person who approves such requests. There is one condition: the ticketing tool must be connected to that channel with write access. Claude Tag is the Anthropic product through which Claude takes part in a channel as @Claude.